**Length limits on environment name and description? And can metadata hold numbers?**

For the Claude API's beta Create Environment call (`POST /v1/environments`), the limits are as follows. `name`, the human-readable label for the environment, must be a string between 1 and 256 characters long, so an empty name is out of range. `description` is optional and tops out at 1024 characters. `metadata` is also optional and is a map of key-value pairs that you supply yourself, with string values. A number therefore goes in as a string:

```json
{
  "name": "python-data-analysis",
  "description": "Python environment with data-analysis packages.",
  "metadata": {"team": "analytics", "revision": "3"}
}
```